Ingrid administers single sign-on for a company that runs the Claude apps gateway. Initial sign-in works, but she has found a quirk in the identity provider (IdP): when a token is refreshed, the response contains no id_token unless the request asks for the `openid` scope a second time.

The Claude apps gateway has a setting for IdPs that behave this way. Claude Code 2.1.260, released on September 3, 2026, added `oidc.scope_on_refresh` to the gateway. It is meant for providers that return an id_token on refresh only when asked for `openid` again, so Ingrid should set it in her gateway's OIDC configuration.

The same release also improved the gateway's refresh-failure log so that it names the step that failed. If refreshes still go wrong, that log shows Ingrid where to look.